**Beta feature list for Claude Managed Agents via Google Cloud**

Claude Managed Agents, including sessions, can be used through Claude Models on Google Cloud (Anthropic managed), the Anthropic-run Claude API reached from a Google Cloud project. These features are in beta:

- Agent configurations, async tools and permission policies
- Cloud sandboxes and self-hosted sandboxes
- Event deltas, GitHub access, memory stores and vaults
- Multiagent orchestration, with dynamic workflows and session threads
- Outcomes, scheduled deployments and session budgets

Anyone planning on self-hosted sandboxes should read the entries about memory stores and workers in the offering's "Features not supported" list.